**Our middleware rewrites earlier user messages to fix typos before every call. Any problem now that we've enabled thinking?**

Yes. With thinking on the Claude API, treat the conversation history as append-only. The reason is preserved thinking: each thinking block is tied to everything that came before it. Rewording an earlier message alters the content that later thinking blocks are tied to.

Let the middleware add new messages at the end of `messages` and leave existing entries alone. A typo fix can happen before the message first enters the history. The thinking blocks themselves need the same care: in a tool loop, the API returns a 400 error if they are edited or rebuilt, so send each response back whole.